**`"evaluated_permission": "ask"` in Claude Managed Agents**

The value `"evaluated_permission": "ask"` on a tool-use event marks a paused tool call in a Claude Managed Agents session (beta `managed-agents-2026-04-01`). It can appear on three event types: `agent.tool_use`, `agent.mcp_tool_use` and `agent.custom_tool_use`. A call marked this way waits until the client answers it. The answer is a `user.tool_confirmation` event, with `result` set to `allow` or `deny`, POSTed to `/v1/sessions/$SESSION_ID/events`.